After a refusal, a video game localization tool switches to a second Claude model for the rest of the session. Its developer sees few cache writes reported on the retry and assumes that the glossary and script were never stored. She plans an extra warm-up request so that later turns can read them.

The warm-up is unnecessary. Fallback credit, a Claude Platform beta (header `fallback-credit-2026-07-01`), affects the bill and leaves caching alone. When the retry redeems the credit token from the refusal, tokens move from `cache_creation_input_tokens` to `cache_read_input_tokens` in `usage`, so they are charged at the read price. The cache on the fallback model, meaning the model that served the retry, is still written. The translator's next turn on that model can read the glossary and script from it.